**Q: A colleague shows up as "developer" in our Claude Console organization, yet she also has roles listed for two workspaces. Is that duplicate data?**

That's the expected arrangement. Roles in a Claude Console organization, the kind used for building with the Claude API, exist at two levels.

At the organization level, each member has exactly one role, such as admin or developer. Your colleague's is developer. At the workspace level, a member has a role in each workspace they can use. A workspace is a subdivision of the organization, such as one for a team or an environment. Since she can use two workspaces, she has two workspace roles.

When reviewing someone's access, look at both: the single organization role and the role in every workspace they can use.